**An `org_` prefix on one side and not the other**

If the organization value on a stored Activity Feed record starts with `org_`, you are reading the activity's `organization_id`, which will not line up with the `organization_id` in a Compliance API Security posture response. The field that does equal it is `organization_uuid`. Security controls join more directly, from `controls[].id` in the response to `control` in the activity. One identifier needs translating first: look up `mdm_chat_required_organization` for any activity whose control is `mdm_cowork_required_organization`.